Friday's migration plan at a grocery delivery company points a Claude workspace at storage in a new cloud account. One investigation request from Anthropic is still pending, and a reviewer uploaded the finding an hour ago. The project manager considers that enough.

Under Enterprise Frontier Safeguards (beta), the order matters. Before you change or remove a workspace's safety data bucket or its Case bucket (the one that holds Safety Case and Transcript files), respond to the workspace's open Safety Cases and wait until they close. If the bucket changes first, Anthropic might not read the response file.

Uploading is only the first step. Anthropic checks `review-responses/` on a schedule, so allow a day. The team should confirm that `status.type` is `closed` in each `review-cases/<id>.json` file and then run the migration.